**Code review: parallel ingestion in `ContextualVectorDB.load_data` (Python)**

Under review is the ingestion loop from the Claude Cookbook contextual retrieval guide (September 13, 2024). It has Claude write a short context for every chunk of a RAG dataset before the chunk is embedded.

```python
with ThreadPoolExecutor(max_workers=parallel_threads) as executor:
    futures = []
    for doc in dataset:
        for chunk in doc["chunks"]:
            futures.append(executor.submit(process_chunk, doc, chunk))
    for future in tqdm(as_completed(futures), total=total_chunks, desc="Processing chunks"):
        result = future.result()
        texts_to_embed.append(result["text_to_embed"])
        metadata.append(result["metadata"])
```

**Loop order.** Documents form the outer loop and their chunks the inner one. Keep it that way, because working document-by-document is what maximizes prompt cache hits.

**Threading.** The signature is `load_data(dataset, parallel_threads=1)`, so callers opt in to concurrency. Results arrive through `as_completed`. Each result's text and metadata are appended together, which keeps the two lists aligned.

**Shared counters.** Every worker updates the `input`, `output`, `cache_read` and `cache_creation` totals, and those updates sit inside a `threading.Lock` (`with self.token_lock:`). This depends on `situate_context` returning a pair, `response.content[0].text` and `response.usage`.

**Request settings.** That method calls `messages.create` with `max_tokens=1000`, `temperature=0.0` and `extra_headers={"anthropic-beta": "prompt-caching-2024-07-31"}`. The beta header is what this September 2024 tutorial used.

**Metadata.** Each record carries `doc_id`, `original_uuid`, `chunk_id`, `original_index`, `original_content` and `contextualized_content`. The raw chunk and the generated context live in separate fields, so neither overwrites the other.

**Nit.** A comment in `process_chunk` says the context is appended, yet `f"{contextualized_text}\n\n{chunk['content']}"` places it in front of the chunk.